Calling `stream.text.each` with a block hands that block each piece of text from a streamed Claude API response as it arrives. The receiver, `stream`, is the object that `client.messages.stream` returns in the Anthropic Ruby SDK. With `print` in the block, the reply appears progressively. One condition applies: the stream must not have been consumed yet. After something such as `stream.accumulated_message` has consumed it, `stream.text` has nothing left to yield.

```ruby
stream = client.messages.stream(
  model: :"claude-opus-5-6",
  max_tokens: 64000,
  messages: [{ role: "user", content: "Write a haiku" }]
)

stream.text.each { |text| print(text) }
```